**Q: How does build-connector tell whether Zapier is already connected?**

Before anything else, the build-connector skill in Anthropic's small-business plugin calls `ToolSearch` for `discover_zapier_actions`. If that doesn't resolve and only an `authenticate` / `complete_authentication` pair of tools shows up, Zapier isn't connected yet. Claude then calls the platform's Zapier authentication tool, which returns an authorization URL, and asks the owner to complete it in a browser. Once the owner finishes, the rest of the tool set becomes available automatically. This connects the Zapier platform only. A specific app such as ServiceTrade or QuickBooks is connected afterward, in a separate step for each app.